A customer support software vendor keeps a list of its claude.ai project IDs. The developer notices that a heavily used project now shows as archived, although the team says it still works there daily, and she worries that her stored ID is dead.

The project may have been upgraded. An upgrade archives the classic project and creates the upgraded project, which is a project in the new projects experience with its own ID. An archived classic project might therefore be one that was upgraded, with the team now working in its successor.

Her stored ID remains usable: both the classic ID and the upgraded project's ID work with the project tag endpoints (beta). They refer to separate projects, though. New work runs in the upgraded project, so she should add its ID to her list alongside the classic one.